`effort` has a different default on each side of a move from Claude Opus 5.5 to Claude Fable 5.2: `medium` on the former, `high` on the latter. The parameter governs how deeply the model thinks. A request that omits it still succeeds on Claude Fable 5.2 but runs one level higher, which appears only as changed cost, latency and results. Give `effort` an explicit value, then repeat your effort sweep on your own evals.